**The clock moves between page one and page two**

A ski resort operator's script downloads Claude Enterprise cost data up to the present moment. The first request succeeds and the second returns a 400 error. Inside the loop, the script recalculates `ending_at` from the current time, so each request asks for a slightly different date range.

On the cost and usage endpoints of the Claude Enterprise Analytics API, a pagination cursor (the marker that fetches the next page) is bound to the query that issued it. Passing an old cursor after changing the date range, `products[]`, `group_by[]`, `order_by`, or any filter returns a 400 error.

The fix is to compute `starting_at`, `ending_at`, and every other parameter once, before the loop, and send them unchanged until the last page. When the script does need different parameters, it discards the cursor and restarts from the first page without one.